`(deleted)` at the end of a line marks a program to stop after an administrator replaces a file or folder under `/usr/libexec/claude-desktop-ssh`, the Linux host folder for Claude Desktop's preinstalled remote server and Claude Code. First repeat the check of owners, modes and checksums. Next, list what still runs from the folder. Then, as root, end each program whose line ends in `(deleted)`, for example with `kill`. This also ends the work that runs under that program. Leave the other programs running.